**Briefing: "Building AI-native: what three founders bet on and what they'd change"**

*What it is.* This Code with Claude session, listed on claude.com, takes the form of a discussion that the audience is invited to sit in on.

*Who takes part.* The listing names three participants, each by first name and company:

- Varun, of Clay
- Madhav, of Emergent
- Shain, of CFO Silvia

*The premise.* The session description opens with a general claim: "Every AI-native founder is betting on two things at once: the product they're building and where the models will be in six months." The first wager concerns the founder's own product. The second is a forecast about the AI models themselves, with a horizon of six months. According to the description, a founder holds both wagers at the same time rather than one after the other.

*The topics.* Two subjects are announced for the discussion. One looks backward, at the calls (that is, the decisions) that defined Clay, Emergent and CFO Silvia. The other is set in the present and looks ahead: how Varun, Madhav and Shain are deciding what to ship next "as the frontier keeps moving," where the frontier means the leading edge of what models can do.